The engineering manager of a small hosting team has four complaints on her list. Night-shift responders perform the same job differently each time. One veteran knows commands that nobody has written down. The existing backup procedure says nothing about fixing errors or undoing changes. And no one knows whom to call when it breaks. These four complaints match the four uses that the runbook skill in Anthropic's Operations plugin names for itself: documenting a task that on-call or ops staff need to run repeatably, turning tribal knowledge (what people know but have never recorded) into exact step-by-step commands, adding troubleshooting and rollback steps to an existing procedure, and writing escalation paths for when things go wrong. A runbook is a step-by-step procedure for a recurring task. She can run `/runbook` with the task name, whether she is starting a new document or improving the backup procedure she already has.